**Getting real thinking-token counts from a streamed TypeScript Agent SDK run**

Assistant messages streamed by the Claude Agent SDK for TypeScript carry output figures that are only `message_start` placeholders, so real numbers have to come from the `usage` of the result message. Even there, a `thinking_tokens` value of `0` can mean that the model or provider supplied no breakdown. The placeholder behavior applies to `output_tokens` and equally to the breakdown holding `thinking_tokens`, which needs TypeScript SDK v0.3.228 or later and is named `output_tokens_details`.

```typescript
function logResultUsage(resultUsage: Usage) {
  console.log(resultUsage.output_tokens);
  console.log(resultUsage.output_tokens_details?.thinking_tokens);
}
```